Lena has inherited a Go service with no API documentation, and she cannot get it running on her laptop. She needs a description of its endpoints, and later a way to see whether a change breaks the clients that call it.

The API Discovery skill in the NightVision plugin, from the Claude plugin marketplace, extracts OpenAPI specifications from source code. It does so through static analysis, so no running application is required. The skill works across Python, Java, JavaScript, C#, Go and Ruby frameworks, which includes Lena's language. It can also diff specs to detect breaking API changes, which answers her second need.

After installing the NightVision CLI and authenticating with an API token, she can type "Extract an OpenAPI spec from this codebase" or invoke `/api-discovery`.